**Q: I assumed the system prompt comes first in a Claude API request, so tool definitions would need their own cache marker. Right?**

The order is the other way around. For prompt caching, the Claude API renders a request as `tools` -> `system` -> `messages`. A breakpoint, which is a block marked with `cache_control`, covers the rendered prompt from the start up to that block. Because tool definitions precede the system prompt, one breakpoint on the last system block caches the tools and the system prompt together:

```json
"system": [
  {"type": "text", "text": "<large shared prompt>", "cache_control": {"type": "ephemeral"}}
]
```

That ordering has a second consequence. Since caching is a prefix match, swapping a tool in the list changes bytes ahead of the system prompt and the messages, which invalidates the cache for the breakpoints in them.